The receptionist at a car repair shop likes the wording of last week's service reminder and wants to reuse it. She also suspects that an older saved email in GoHighLevel still carries an outdated subject. Both jobs belong to the manage-email-templates skill in the Email Marketing for GoHighLevel plugin, listed in the Claude marketplace. The skill does three things: it lists the email templates in GoHighLevel, it saves an email as a new template, and it changes the text, subject or name of a template. She can ask for her email templates to find the old one and then have its subject changed. For the reminder, she can say "save this as a template," a phrase that the skill's description names as a reason to use it.